The no-match error is what an application returns when a `str_replace` command from the Claude API's text editor tool (`str_replace_based_edit_tool`) names old text that appears nowhere in the file. It goes back to Claude as a `tool_result` block, the reply to a tool call, with `"is_error": true` and an appropriate message such as this one:

```json
{
  "type": "tool_result",
  "tool_use_id": "toolu_01A09q90qw90lq917835lq9",
  "content": "Error: No match found for replacement. Please check your text and try again.",
  "is_error": true
}
```